A user may want Claude to do the preparation in the browser but keep the final check before anything is submitted or sent. The way to get this is to write the checkpoint into the request. For a vendor application, the prompt can end with "Pause before submitting for my review", and for drafted email replies it can say "Don't send, just stage them for my review." Both wordings are examples of prompts for Claude in Chrome, the extension on paid plans.